A vendor of board-game rulebook software installs its product in whichever cloud each publisher uses. The solutions engineer wants a checklist showing where Claude's interrupted long replies can be continued.

The feature is Resumable Messages (beta header `resumption-2026-10-08`), and it is in beta on all of these platforms:

- Claude API
- Claude Platform on AWS
- Amazon Bedrock
- Amazon Bedrock (bedrock-runtime)
- Claude Models on Google Cloud, both Anthropic managed and Google managed
- Microsoft Foundry

Two AWS limits belong on the checklist. Neither Bedrock option offers the feature in AWS GovCloud. On bedrock-runtime, it works through InvokeModel only, and not through Converse. For a publisher on bedrock-runtime, the engineer should therefore confirm that the calls go through InvokeModel and that the deployment is outside GovCloud.